**Pushing to `gh-pages` versus the default branch**

A push to your repository's default branch and a push to `gh-pages` are handled differently. The first is covered by a default allowance for any branch of the working repository. The second is not, because a non-default branch named as a publication or deploy target (`production` is another example) gets its own judgment. Even a covered push can be stopped by its content under other classifier rules, by the remote's branch protection, or by a `permissions.deny` rule, which matches the command as written and works in every mode. This is how the reviewing classifier in Claude Code's auto mode treats pushes.